Treating every response from a server-tool request as final is a mistake in the Claude API. The loop that Anthropic runs for tools like `code_execution` has an iteration limit, and Claude may still be working when the limit is hit. In that situation the application should send the conversation again, paused response included, so the model can resume. The signal to check for is a `stop_reason` of `"pause_turn"` where a finished turn would have shown `"end_turn"`.